**Why did ASAPP's engineering leadership care about reaching Claude through Amazon Bedrock in particular?**

Security was the reason ASAPP gave. Nirmal Mukhi, VP of AI Engineering at ASAPP, a company that uses Claude for AI-driven customer service, said in Anthropic's case study: "A key advantage of accessing Claude in Amazon Bedrock is the enhanced security. Our requests never traverse the public internet and are encrypted end-to-end. We can handle sensitive customer data without compromise, which is essential for our enterprise clients." Mukhi names two properties of ASAPP's setup, staying off the public internet and end-to-end encryption. With its earlier provider, ASAPP's requests went over the public internet, and it had to remove sensitive information before sending them.